**Attempts that stop before they finish**

When Claude API attempts keep ending early and report `stop_reason: max_tokens`, they are hitting the output cap. A ceiling of 64,000 tokens covered nearly every turn Anthropic tested: just 7 among roughly 18,000 ran past it. Lifting the cap that far also brought no increase in cost per solved task, according to the same internal, directional tests. The parameter to change is `max_tokens`; set it to 64,000.